**Where the workspace ID goes when deleting a vault credential**

A workspace ID can sit in the URL or in a header when a vault credential is deleted, depending on the cloud platform. A path of the form `/v1/projects/{project}/locations/global/workspaces/{workspace}/invoke/v1/vaults/...`, which also carries the project, belongs to the sample call for Google Cloud (Anthropic managed). Sending the ID in the `anthropic-workspace-id` header is what the sample call for Claude Platform on AWS does. Both calls invoke Delete a Credential, a beta Claude API endpoint.